The Compliance API session endpoints list the sessions that users run in Claude apps and agents, such as Cowork and Claude Code, and return the transcripts of those sessions to compliance reviewers. A session here means one conversation with Claude. The endpoints support two kinds of work: eDiscovery (electronic discovery) exports and data loss prevention (DLP) enforcement. Only Claude Enterprise organizations can use them, and coverage of some products is in beta.